**When my agent stops, I see `background_tasks` and `session_crons` on the hook input. What's inside those arrays?**

Both optional arrays appear on the `Stop` and `SubagentStop` hook inputs of the TypeScript Agent SDK. Entries in `background_tasks` are `BackgroundTaskSummary` objects: `id`, `type`, `status` and `description` are always there, while `command`, `agent_type`, `server`, `tool` and `name` are optional. All nine are strings. Entries in `session_crons` are `SessionCronSummary` objects with four required fields: the strings `id`, `schedule` and `prompt`, and the boolean `recurring`.

```typescript
function report(input: StopHookInput) {
  for (const task of input.background_tasks ?? []) {
    console.log(task.id, task.type, task.status, task.description);
  }
  for (const cron of input.session_crons ?? []) {
    console.log(cron.id, cron.schedule, cron.recurring, cron.prompt);
  }
}
```